**Q: My headers script prints `Authorization=Bearer abc`, like the environment variable format. Claude Code telemetry stopped arriving. What went wrong?**

The format is the problem. A script configured as Claude Code's `otelHeadersHelper` must output valid JSON whose string key-value pairs represent HTTP headers:

```bash
#!/bin/bash
echo "{\"Authorization\": \"Bearer $(get-token.sh)\", \"X-API-Key\": \"$(get-api-key.sh)\"}"
```

When the helper fails, or prints anything that doesn't meet those requirements, your telemetry backend receives nothing from the session until the helper works again. To find and fix the cause, start from the `otelHeadersHelper failed` warning. Helper-generated headers are used only with the `http/protobuf` and `http/json` protocols.